Executive non-compete agreements supply the running illustration for Westlaw Deep Research in Claude. A user begins by asking how California courts have treated such agreements since 2020. Later the user writes, "I asked you to research California non-competes earlier. Can you now retrieve the full report?" A last request compares Texas law over the same period. This sequence of research, retrieval and follow-up makes up the example use cases in the CoCounsel Legal plugin's README.